`enum`, `const`, `anyOf`, `allOf` and `$ref`/`$defs` are supported keywords in schemas for structured outputs, the Claude API capability that holds responses and tool inputs to a JSON schema. They combine with the basic types: object, array, string, integer, number, boolean and null. Two structural limits apply: recursive schemas are not supported, and neither are complex array constraints.

```json
{
  "type": "object",
  "properties": {
    "kind": {"const": "task"},
    "priority": {"type": "string", "enum": ["low", "high"]},
    "done": {"type": "boolean"}
  },
  "required": ["kind", "priority", "done"],
  "additionalProperties": false
}
```